**Worked example: reading five entries from effective organization settings**

Suppose a call to the Compliance API's `GET /v1/compliance/organizations/{organization_id}/settings` returns these entries in its `settings` array:

```json
[
  {"type": "string", "name": "claude_code_review_level", "value": "medium"},
  {"type": "skill_publish_policy", "name": "claude_ai_skill_publish_policy", "value": "review"},
  {"type": "string", "name": "claude_in_chrome_default_site_policy", "value": "block"},
  {"type": "string_list", "name": "claude_in_chrome_blocked_sites", "value": []},
  {"type": "data_retention", "name": "data_retention_periods",
   "value": {"all": {"type": "fixed", "duration": 6, "timescale": "month"}}}
]
```

The first entry sets `medium` as the default level for Claude's code reviews, out of `low`, `medium` and `high`. Only repositories that lack their own review level use it.

The second entry, the admin setting "Publishing", means that a skill or plugin a member publishes to the organization is held for an administrator's approval. A value of `open` would publish it without review, and `off` would refuse it. A member's role can limit publishing further, and the response does not show role limits.

The third and fourth entries belong together. An empty blocked list might suggest that Claude's browsers can go anywhere, but the default policy ("Default for all sites") is `block`, so Claude can use only the sites in `claude_in_chrome_allowed_sites`. The blocked list marks the full boundary only under `allow`, where all sites except the blocked ones are usable.

The last entry has the key `all`, which covers every data type and is always the only key when present. Its `fixed` window is 6 months, measured from each item's last activity. The `timescale` can also be `day`, and the alternative shape, `{"type": "indefinite"}`, keeps data with no time limit. In a map without `all`, a data type with no key has no organization-level administrator-configured period in force, although Anthropic's service defaults may still apply.